**Claude Tag API quick facts: audience, header, Python resources**

The Claude Tag API works with the Slack channels and workspaces that Claude Tag holds settings for. It is in beta, and only Claude Enterprise organizations can use it. Its beta header is `experimental-claude-tag-2026-10-21`. The Anthropic Python SDK exposes two Slack resources for it:

- `client.beta.organization.claude_tag.slack_channels` for channels
- `client.beta.organization.claude_tag.slack_workspaces` for workspaces

Each resource has a `retrieve` method that reads a single object by its API ID.